# Troubleshooting the Agent SDK workshop guided demo: sub-agents and memory

These entries apply to the company-briefing agent that runs with `./workshop demo`. It is built on the Claude Agent SDK for Python, uses `claude-sonnet-4-6` for the main agent, and is controlled by switches in `config.py`.

**No `Task` calls appear in the console.**
`Task` is the tool through which the main agent delegates to sub-agents, and it arrives at Stage 2. Set `ENABLE_SUBAGENTS = True`, keep `ENABLE_TOOLS = True`, and re-run the demo. The main agent should now coordinate, leaving the digging to `researcher` and the verification of key claims to `fact_checker`.

**The second run does not know my preference.**
Confirm that `ENABLE_MEMORY = True` is set together with `ENABLE_TOOLS` and `ENABLE_SUBAGENTS`, which is the Stage 3 configuration. Then check the two halves of memory in order:

1. *Writing.* State a preference during a run, such as "keep briefings under 200 words," and watch for a `save_memory` tool call. Open `memory_store.json` to see the raw store.
2. *Reading.* Exit and run again. The message `Loaded memories from previous sessions:` should print before the agent starts, and the briefing should honor the preference unprompted.

**The agent uses my preference, but I saw no tool call that read it.**
Reading is handled by a hook, a Python callback that the SDK triggers automatically. It is registered in the `hooks` option:

```python
hooks = {"UserPromptSubmit": [memory_hook]}
```

The `UserPromptSubmit` event occurs whenever a user message is about to be sent to the model, and the hook injects the stored memories at that point.

**Old preferences return after I restart the terminal.**
Memories are meant to survive terminal restarts. To make the agent forget, delete `memory_store.json` or run `./workshop reset`.